Two consultants compare notes: Dana, on a Claude Team plan, invited an outside client to an artifact by email with no setup, while Karim, on Claude Enterprise, can't. The difference comes from defaults. The artifact setting Email invitations outside your organization starts on for Team plans and off for Enterprise plans. Karim's next move is to ask an Owner to turn it on in Organization settings > Artifacts.

That request won't work everywhere. Some organizations can't invite people from outside at all, including those with:

- HIPAA-ready configurations
- CMEK (customer-managed encryption keys)
- education or K-12 terms
- zero data retention with redaction
- a hybrid deployment

If Karim's organization falls in one of these groups, outside email invitations aren't available to it.